Claude Models on Google Cloud comes in two separately listed forms, one labeled Anthropic managed and one labeled Google managed. Both support the Messages API, Anthropic's interface for sending prompts directly to Claude. The status in each form is "Available" for all models, so the choice between the Anthropic managed and the Google managed variant does not change whether the Messages API is offered.